# How the timing of a failure decides whether Claude Code retries

Claude Code retries transient failures up to 10 times with exponential backoff, meaning that the wait grows between attempts, before it shows an error. A failure that arrives partway through Claude's response isn't always retried. Any runtime error on screen therefore comes after whatever retries apply to that failure. The outcome depends largely on how far the response had progressed.

**Early in the request.** Server errors, overloaded responses and request timeouts that arrive before any of the response has streamed are retried. A dropped connection has a slightly wider window: as long as Claude has completed no part of its response, thinking included, the request is re-issued with the same backoff and the turn continues, even if some text had begun to stream.

**Thinking finished, no text or tool call started.** A server error or overloaded response is retried here too, a server error up to two times. Before v2.1.284, the turn ended with the error at this point. A dropped connection gets up to two re-issues in quick succession, and repeated drops end the turn with `Connection lost before a response was produced`.

**Output under way.** Once Claude has completed a block of text or a tool call, or has started one after finishing its thinking, a server error, dropped connection or stalled stream no longer triggers a re-run, because the same tool calls could execute twice. Claude Code keeps the completed work, runs finished tool calls and continues from their results. Before v2.1.199, a mid-stream server error discarded the partial output and failed the whole turn.

**Response finished.** The same three failures cause no retry after the response is complete. Claude Code keeps the full response and ends the turn normally.